**Starting state of Google's data retention and data sharing**

In a newly created Google Cloud project, the data retention setting and the data sharing setting both start off. Off is the state that Enterprise Frontier Safeguards (EFS, beta) requires for Claude models, so a platform whose linked projects are all new can skip the step that disables them. Projects where either setting is on do need that step. An organization that uses the Cyber Verification Program should not change either setting until it has asked its Anthropic account team.